A parallelization workflow provides focused attention as one of its benefits. The pattern splits a complex task into specialized requests to Claude that run in parallel, followed by a step that aggregates the results. Since each request covers only its own sub-task, Claude can concentrate on one specific analysis at a time instead of juggling multiple complex considerations.